**Adjusting one session without editing saved configuration**

An agent built with the Claude Agent SDK may have stable behavior stored in a CLAUDE.md file or an output style and still need different emphasis for a single run. There is no need to pick one method or edit the stored file, because the customization approaches compose. Keep the persistent file for long-lived behavior and pass the temporary instructions in `append` on the `claude_code` preset, set through `systemPrompt` in TypeScript or `system_prompt` in Python.